`user_profile_id` is an optional String argument of the `anthropic_workspace` resource in the Anthropic Terraform provider, holding the ID of a user profile to attach to the Workspace. Once attached, every inference request through the Workspace must name that profile, and the API rejects a request naming none or a different one. The profile can't be replaced or removed later, so a plan that changes the value fails. The profile also can't be deleted until every Workspace that has it is archived.